Projects in Claude are available to all users, and that includes people with free Claude accounts. Free accounts do have a cap: a free user can create a maximum of five projects. A project can have project instructions, which give Claude context and requirements that apply only to the chats within that project.